**Annotated sample: two lines of Message Batch output**

A developer sent two greetings to `claude-opus-5-6` through the Message Batches API, which runs Messages requests asynchronously on the Claude API. The request labeled `my-first-request` came first in the list and `my-second-request` came second. The results arrived as follows, with each message trimmed to two fields:

```jsonl
{"custom_id":"my-second-request","result":{"type":"succeeded","message":{"id":"msg_014VwiXbi91y3JMjcpyGBHX5","stop_reason":"end_turn"}}}
{"custom_id":"my-first-request","result":{"type":"succeeded","message":{"id":"msg_01FqfsLoHwgeFbguDgpz48m7","stop_reason":"end_turn"}}}
```

*The format.* Results use `.jsonl`: each line is a valid JSON object that describes one request. A line has the `custom_id`, which is the unique label the developer assigned, and a `result` object with a `type`. For `succeeded`, the result also holds the full `message`. The API version of the results is the version of the request that created the batch.

*The order.* The second request appears on the first line. Results can come back in any order, so line position does not identify a request. Always match on `custom_id`.

*The location.* The batch's `results_url` property points to the download. The Console offers the results too, provided that the organization's permissions allow it.

*The size.* Two lines are small, but a batch can contain up to 100,000 requests and its results can be large. Stream them back instead of downloading everything at once. The Python SDK streams in memory-efficient chunks and yields one result at a time:

```python
import anthropic

client = anthropic.Anthropic()

for result in client.messages.batches.results("msgbatch_01HkcTjaV5uDC8jWR4ZsDV8d"):
    print(result.custom_id, result.result.type)
```

Here `result.custom_id` names the request, and `result.result.type` is the value to branch on.